A film festival's scheduling assistant, written in Go, is gaining beta context management from the Claude API so that long planning sessions stay manageable. Its developer knows the names of the betas to switch on and wonders what form the request wants them in.

On the Anthropic Go SDK's `BetaMessageNewParams`, the `Betas` field has the type `[]anthropic.AnthropicBeta`. A string literal can be written straight into that slice: `"compact-2026-01-12"` for compaction, or `"context-management-2025-06-27"` for the edits that clear content such as old tool results. The context-management beta also has a typed constant, `anthropic.AnthropicBetaContextManagement2025_06_27`.

```go
// compaction
Betas: []anthropic.AnthropicBeta{"compact-2026-01-12"},

// clearing edits, as a literal
Betas: []anthropic.AnthropicBeta{"context-management-2025-06-27"},

// clearing edits, as the constant
Betas: []anthropic.AnthropicBeta{anthropic.AnthropicBetaContextManagement2025_06_27},
```

One of these lines goes beside a matching `ContextManagement` value, and the request is sent with `client.Beta.Messages.New`.